Consider an account settings page where a signed-in customer can connect Claude as another login method. It may be tempting to make the control an ordinary link, but that does not fit here, because the person is already logged in to your product. The Sign in with Claude beta on Claude Platform calls for this flow to begin from a form.